**Caching tool results in the tool runner: how four SDKs differ**

The tool runner is a beta feature of the Claude SDKs that runs tools when Claude calls them and manages the request/response cycle. A tool's output goes back to Claude in a `tool_result` block. Developers can modify that output before Claude receives it, and a common change is adding `cache_control` so that prompt caching covers the result. The marker `{"type": "ephemeral"}` helps most when a tool returns a lot of data, such as document search results, that later API calls should reuse from the cache.

Where the change happens depends on the language.

In Go, the runner gives no way to set `cache_control` on the outer `tool_result` block at present. The tool handler puts it on the inner content block that it returns.

Java has the same limit on the outer block. The tool builds its `BetaToolResultBlockParam.Content` with `ofBlocks()` in place of `ofString()` and sets `cacheControl` on the inner text block.

PHP offers no callback for mutating the generated `tool_result` block. The developer assembles the result by hand and passes it to `$runner->pushMessages()`, which makes the runner skip its automatic append for that turn.

Ruby appends results on its own and has no hook that returns them. After `runner.next_message` returns, the results sit in the last entry of `runner.params[:messages]`, where code can edit them before the next request goes out.

These approaches fall into three groups: marking the inner block from within the tool (Go, Java), replacing the automatic append (PHP), and editing the messages array afterward (Ruby).